**Q: I'd love a hands-on way to practice evaluating AI answers instead of just reading about it. Is there an exercise I can do with Claude?**

Try the Expert Discernment exercise from Claude Academy's AI Fluency Framework Foundations course. Pick a topic you know well, start a new conversation with Claude, and ask it for three different explanations or analyses of one specific aspect of that topic. A photographer might request three explanations of depth of field, and a cook might request three analyses of fermentation techniques. Then evaluate each one in three ways: Product Discernment (the quality of the output), Process Discernment (how Claude approached the task) and Performance Discernment (how Claude behaved during the interaction).